Dana runs an agency with a dozen retail clients, each with separate ad accounts and some selling in more than one marketplace. Her staff lose time moving between accounts and assembling reports one client at a time.

Adspirer Retail Media Ads, a Claude marketplace plugin for Amazon Ads and Walmart Connect, is described in its listing as "Built for agencies and brands alike." Three features bear on Dana's problem. It offers multi-account and multi-marketplace management. It produces client reporting across an agency's whole book, meaning its full set of clients. And it allows switching between brands and accounts in conversation, so an account manager can change clients within the chat. The plugin is meant for brands too, so the same features apply to a company running its own ads.